`eager_input_streaming: true` addresses long silences in streamed Claude API responses. By default, the API buffers and validates each tool-input parameter before sending any `input_json_delta` event (the event that carries fragments of tool input) for it. When Claude writes a file body, a code block or a document as an argument, that wait can last minutes. With the flag on the tool definition, the buffering is removed for that tool.

```json
"eager_input_streaming": true
```

A client that has no way to handle invalid JSON should leave the flag unset.